**Default when `allowed_callers` is omitted**

`allowed_callers` is an optional field in Claude API tool definitions that states who may invoke a tool. When a definition leaves it out, the tool defaults to model-only invocation: the model can call it directly, but code in the code execution environment cannot. Programmatic Tool Calling (PTC), in which Claude writes code that calls tools and which uses the beta messages API, therefore covers only the tools whose definitions include the field with a code execution caller, such as `code_execution_20250825` in the Claude Cookbook tutorial of November 24, 2025.